**Shell variables can reach your server's model calls**

Anthropic variables left in your terminal get passed by Docker Compose to the self-hosted Claude Managed Agents server, which then uses them for model calls. Clear them first with `unset ANTHROPIC_BASE_URL ANTHROPIC_API_KEY ANTHROPIC_AUTH_TOKEN`. A stack built from extra Compose files needs all of them named, base `docker-compose.yml` and any `docker-compose.override.yml` included, in `COMPOSE_FILE`. One example is `export COMPOSE_FILE=docker-compose.yml:docker-compose.egress.yml`. A custom project name goes in an exported `COMPOSE_PROJECT_NAME`.